Redlining a contract with tracked changes and then writing up the analysis as a memo, all in the same app, is possible through Claude add-ins for Word, Outlook, Excel and PowerPoint, which come from the Microsoft Marketplace. Searching and analyzing material held in Teams, SharePoint, OneDrive or Outlook takes a different route, the Microsoft 365 connector. Anthropic's legal industry guide presents the add-ins and the connector as the two parts of Claude for Microsoft 365.